# Side by side: a fresh checkpoint and a saved one

A verifier for Anthropic's Access Transparency transparency log (beta) handles two kinds of checkpoint, the signed statement of tree size and root hash. They play different roles and face different signature rules.

| | Newly fetched | Saved on an earlier run |
| --- | --- | --- |
| Role | Untrusted API output | One of the verifier's two anchors, alongside the self-derived origin |
| Comes from | Checkpoint endpoint on the first run; afterwards, a consistency proof request from the saved tree size | The verifier's own storage |
| Valid signatures needed | One from every required key | One in total |
| Which keys count | Keys required on the fetch date | Any key that was signing when it was saved |

**Building the required list.** Start from Anthropic's Published key fingerprints table and take the keys listed as signing on the day of the fetch. Then adjust:

- Remove keys whose algorithm the verifier does not support.
- Remove the ML-DSA-65 key when the date is earlier than February 12, 2027.
- On the switch date of a planned rotation, require the old ECDSA key or the new one, according to which the checkpoint names.

**Where the verifier key set fits.** The API's key set delivers key material but has no say over the required list or the key dates. A served key is usable only when its algorithm is supported and its fingerprint appears in the published table. Compute that fingerprint locally by base64-decoding `public_key` and taking its SHA-256. If a required key is absent from the key set, reject the fresh checkpoint instead of shortening the list.